An application that wants to stay on the Claude 4 series while adding web or desktop automation has exactly one listed choice, and so does an application that wants a Haiku model. In neither case does the platform restrict the pick, since every platform that supports the beta browser and computer use SDK toolsets (Python and TypeScript, Messages API) lists both. The Claude 4 series option is Claude Opus 4.8, and the Haiku option is Claude Haiku 5.5.